**How Claude Tag actions are traced**

Claude Tag leaves each action traceable in the tool where it happened. Posts in Slack come from the Claude app in Slack. Commits and pull requests show the Claude GitHub App as the author, and they carry a link back to the Slack thread that started them. Claude Tag is the integration that lets a team tag @Claude in Slack to take on work with the organization's tools, and it is in beta on Team and Enterprise plans.